**Per-skill limits in SEP-2640**

SEP-2640, the MCP Skills Extension proposal created 2026-04-23 (status Final), fixes two limits for each skill served over the Model Context Protocol. Both are measured on `resources`, the array in a skill's entry that lists its files.

| Limit | Value | Counted over |
| - | - | - |
| Resources per skill | 512 entries | Entries of `resources`, `SKILL.md` included |
| Total file size per skill | 16 MiB (16,777,216 bytes) | Sum of `size` over `resources` |

The `size` field is the byte length of a file's raw content.